**MCP tools are model-controlled**

Tools are one of the three core primitives of a Model Context Protocol (MCP) server, alongside resources and prompts. A tool is a function that Claude controls entirely. Claude chooses the moment to call it, and Claude itself uses the result directly to accomplish the task it is working on. This is what "model-controlled" means, in contrast to resources, which the app controls, and prompts, which the user controls.